"Enforce SSO for Claude.ai" is a setting that, when enabled on a Claude for Education account, cuts off access for one group of users: those with an existing Free, Pro, or Team account under their university email who are not added to the university's single sign-on (SSO) application. Their accounts are not deleted. The users simply can no longer access them, because they are unable to log in via SSO.